Plans for a hospital foundation's charity ball have changed. The volunteer chair has to relabel dozens of attendees, regroup others and adjust who may bring a companion, and editing one record at a time would take all evening.

The RSVPify connector for Claude, which links Claude to the RSVPify event operations platform, has a family of tools whose names start with `bulk_`. Its Claude marketplace listing includes these six:

```
bulk_group_guests
bulk_ungroup_guests
bulk_tag_guests
bulk_untag_guests
bulk_update_import_contacts
bulk_update_plus_one_allowance
```

Four of them come in pairs: `bulk_group_guests` with `bulk_ungroup_guests`, and `bulk_tag_guests` with `bulk_untag_guests`. The two update tools are named for import contacts and for the plus-one allowance, a plus-one being a guest's companion. The grouping, tagging and plus-one names line up with the three changes on the chair's list, which she can put to Claude in the conversation.